**Was Lex planning to build its own language model next?**

Anthropic's case study describes a different plan. In its forward-looking part, it said founder Nathan Baschez and the Lex team were focused on refining the user experience of their AI-powered writing platform. That meant creating an interface for writers to compare versions, collaborate with AI and navigate complex writing projects. Baschez described a division of labor between the two companies: "We're focused on improving our application layer, while Anthropic is focused on developing even better models for us to use." The case study said this approach lets Lex play to its strengths while drawing on Anthropic's AI expertise.